Before touching any code in a farm-irrigation planning agent, a contractor wants a starting record that makes later claims of improvement checkable. The agent is moving to Claude Fable 5.2 on the Claude API, a model with preserved thinking, where editing earlier history invalidates the `thinking` blocks that follow.

The record has two halves. Five assumptions scope the migration: its scope, the traffic classes, the platform and model, the enforcement status of the check, and the quality bar.

The baseline then holds three measurements from a slice of captured conversations: the share of conversations with a break, the distribution of the turn at which the first break occurs (reported as median and range), and the slice's replayed-thinking coverage. Breaks are counted per conversation, since a stale block fails again on every request that replays it and per-request counts overstate the damage.